A procurement officer at a manufacturer receives a request from the security team for an AI service that hunts for exploitable weaknesses in code. The company already has a commitment with Anthropic, and he wonders whether this purchase can draw on it.

For Rubrik Code Guardian, it can. Rubrik Code Guardian is an AI code security service powered by Claude, and it is available through the Claude Marketplace. Its listing there states: "If you have an existing Anthropic commitment, you can apply it here." The condition is an existing commitment, which this company has. To proceed, the officer can use the "Request to buy" option on the listing, which also invites buyers to contact the team to find the right path for their organization.